**Users of my Managed Agents app send follow-up messages while the agent is running a long data export tool. Can the agent reply before the export ends?**

Yes, with async tools, which launched in beta for Claude Managed Agents on December 9, 2026. With the feature on, the agent can keep working and respond to your messages while its tool calls are still running, so a follow-up doesn't have to wait for the export.

You turn it on by setting `async_tools` to `{"type": "enabled"}` when you create the session. Plan for client work before doing so: enabling async tools changes how your client answers tool calls. Read "Async tools in Claude Managed Agents" first and adjust your tool-handling code to match.